**The `--provider` flag of `claude-security`**

`--provider` tells `claude-security`, the Claude Security plugin's shell command for Claude Code, which provider receives your code. Add it for any scan in the sandbox, which runs only on Linux. Its values are:

* `anthropic`: paid plan or Anthropic API
* `bedrock`: Amazon Bedrock
* `vertex`: Google Cloud's Agent Platform, formerly Vertex AI
* `foundry`: Microsoft Foundry

```bash
claude-security --provider bedrock
```

On Windows, `--no-sandbox` replaces this flag.